When an analysis should run on a lab's cluster, a server, a lab machine, or the user's personal computer, Claude can execute its code there. Claude Science calls this option the user's own compute; servers, lab machines, and clusters have to be connected by the user. It stands beside cloud execution, which is what Claude Science uses by default for running code.